**What's a "worker" in self-hosted Managed Agents?**

A worker is the program that does the agent's hands-on tool work. In self-hosted Claude Managed Agents, it polls your server (`cma-server`), takes work from it, and runs the agent's shell and file tools in your sandboxes, which are containers, VMs or other isolated workspaces.

Workers come in two forms: an `ant beta:worker` command, which is part of the `ant` CLI, or an SDK worker.

You need workers because the server never runs an agent's shell or file tools. It serves the API, runs the agent loop, stores data and calls the model, and it leaves those tools to the workers.